**Reading documents that mix print and handwriting**

Insurance forms and report forms often have typed labels with handwritten answers, and Claude can capture both kinds of text in one request. A Claude Cookbook example passed a JPEG of a vehicle incident report to `claude-opus-5-5` via the Anthropic Python SDK and asked it to "Transcribe this form exactly." One returned line read "Was anyone injured? □ Yes ■ No", where ■ marks the checked box and □ the unchecked one. Headings, entered values and blank lines came through too. The recipe "How to transcribe documents with Claude" presents this under transcribing forms.